An engineer at a parcel-locker company notices that a pipeline fails as soon as a server error hits during the creation of a new agent. He proposes wrapping `terraform apply` in a loop that tries three times, on the theory that the tooling forgot to do so.

The behavior is intentional. After a server error or a dropped connection, the Anthropic Terraform provider (`anthropics/anthropic`) doesn't retry most create requests, in order to avoid duplicates. In either case the object might already exist on Claude Platform while being absent from Terraform state.

A blind loop brings back the risk that the provider avoids, because the next apply can create a duplicate or fail when such an object hasn't been imported. The better procedure is to stop after the failure, check whether the agent exists, and import it with an `import` block if it does.